**What credential does a self-hosted sandbox worker use, and where do I get it?**

For Claude Managed Agents self-hosted sandboxes (environments created with `config.type: "self_hosted"`, where tools run on your infrastructure), the worker uses an environment key, conventionally set as `ANTHROPIC_ENVIRONMENT_KEY`. Generate it in the Console: open the environment's page and choose "Generate environment key". The value looks like `sk-ant-oat01-...`.

Its scope is the work queue of a single environment, which is the queue your worker long-polls for work. Console-generated environment keys don't work on Claude Platform on AWS or on Claude Models on Google Cloud (Anthropic managed), where the worker authenticates with that platform's credentials.